The Node/TypeScript SDK v2 guide of the mcp-builder skill, in Anthropic's anthropics/skills repository, gives a short rule for picking a transport for a Model Context Protocol (MCP) server. It advises stdio, where messages pass over standard input and output, for local tools that a host launches as a subprocess. For remote services and for servers with multiple clients, it recommends Streamable HTTP.